Acceptance rate measures how often users keep what a Claude Code tool proposes. From Claude Code Analytics API data, compute it as `accepted / (accepted + rejected)`, once for each tool type under `tool_actions`: `edit_tool`, `multi_edit_tool`, `write_tool` and `notebook_edit_tool`. In Python, for one `record` from the response:

```python
edit = record["tool_actions"]["edit_tool"]
rate = edit["accepted"] / (edit["accepted"] + edit["rejected"])
```

With `accepted` at 45 and `rejected` at 5, `rate` is 0.9, or 90 percent.